**Worked example: reading the groups of a Claude Enterprise**

A group in Claude Enterprise (claude.ai) is a set of members with roles attached. An administrator wants a report of which groups a script may edit. The Admin API endpoint `GET /v1/organizations/rbac_groups` supplies the list, and the Enterprise Admin API key needs the `read:rbac_groups` scope. The Python SDK places the method under its beta namespace:

```python
client = anthropic.Anthropic()

groups = client.beta.organization.rbac_groups.list(limit=20)

for group in groups:
    print(f"{group.id}: {group.name} ({group.source_type})")
```

The HTTP response has three top-level fields, `data`, `has_more` and `next_page`:

```json
{
  "data": [
    {
      "type": "rbac_group",
      "id": "rbac_group_01UvWxYzAbCdEfGhIjKlMn",
      "name": "Engineering",
      "source_type": "direct",
      "role_ids": ["rbac_role_01CdEfGhIjKlMnOpQrStUv"],
      "created_at": "2026-03-18T10:01:42Z",
      "updated_at": "2026-05-02T08:55:09Z"
    }
  ],
  "has_more": false,
  "next_page": null
}
```

Each entry gives an ID prefixed with `rbac_group_`, a name, two timestamps and `role_ids`, whose values start with `rbac_role_`.

The field that answers the administrator's question is `source_type`. Engineering is `direct`, meaning that the enterprise created it in claude.ai organization settings or through the API, and every group endpoint works on it. The list also includes groups marked `scim`, which an identity provider provisioned. A script can read those, but an attempt to rename one, delete it or change its membership returns 400, since the identity provider owns the group.